**How fast does Anthropic pick up a Safety Case response file?**

*Q: I uploaded our response to `review-responses/` twenty minutes ago and the Safety Case still says open. Is the upload broken?*

Twenty minutes is too early to tell. In Enterprise Frontier Safeguards (beta), a Safety Case is Anthropic's request for your team to investigate a set of messages, and the response file is the JSON your team writes back to the Case bucket with its findings. Anthropic doesn't react to that upload immediately. It looks at the `review-responses/` prefix on a schedule, so give it a day before you expect the Safety Case to close. Set any alerts on your side with that one-day allowance in mind.